While reviewing a pull request for a podcast production app, a new hire notices the string `managed-agents-2026-04-01` attached to requests that create the show-notes agent. It looks like a leftover date stamp to her, and she suggests deleting it.

The string should stay, because it is a beta header. On Claude Platform, beta headers let a developer access experimental features and new model capabilities before those become part of the standard API. The show-notes agent runs on Claude Managed Agents and relies on its agent toolset, the built-in tools such as `read`, `write` and `web_search` that Claude uses autonomously within a session. That toolset is in beta on every model, and `managed-agents-2026-04-01` is the beta header it requires. Keeping the header in those requests is how the app gets access to this beta feature.